In `/claude-api build-eval`, the Claude API skill's eval workflow, `runner-scaffold.mjs` plays a second role: it is the yardstick for a runner the project already owns. The existing runner stays in place. Before the hillclimb loop (`/claude-api hillclimb`) starts, though, it has to be checked for the scaffold's properties, which include flags for variant, model and reps, resume support, backoff, a time ceiling per case, a failure sidecar and a harness-integrity gate.